# What `available` and `active` tell you about an External Storage

In the Claude Platform Admin API, an External Storage is Anthropic's record of the Amazon S3 bucket you use for Enterprise Frontier Safeguards (EFS) customer-owned storage, which is in beta. Its status reports setup progress, and it stops short of proving where data is going.

**`available`.** An activate request, which has no body, makes Anthropic check the bucket, its KMS key, and the roles for Sealed Safety Data while the request runs. In Python:

```python
client = anthropic.Anthropic()

storage = client.beta.organization.external_storage.activate(
    "estrg_01SDCCSbTxrXDpWc1phhtcfK"
)
print(f"status: {storage.status.type}")
```

`available` means every check passed and the bucket is ready to attach. Should Anthropic refuse the AWS account ID, bucket name, or region, you get a 400 error that lacks `error.details.error_code`, and its `message` tells you what to do.

**`active`.** This status follows a successful attach: a `POST /v1/organizations/workspaces/{workspace_id}` that sets `inference_data_privacy.safeguards_storage` to type `external` with the bucket's ID in `external_storage_id`. The Claude Console calls that field **Sealed Safety Data storage**.

**What no status shows.** An attach needs time to take effect. In the meantime, Sealed Safety Data from a workspace that had no safety data bucket might go to Anthropic-managed storage. Seeing `active` doesn't confirm the change, and reading the workspace back doesn't either. The evidence is in the bucket: new objects under `slab/` or `safeguards-data/slab/`.

The first object starts a clock. Anthropic's servers pick up the change at different moments, so limit the workspace to test requests with no sensitive data until 10 minutes after that object arrives. This evidence fails when another workspace already sends data to the bucket. In that case, ask your Anthropic account team before real traffic begins.